REVIEW.md, the review instruction file of the anthropics/anthropic-sdk-python repository, opens its list of "Important" findings with violations of the repository's `CLAUDE.md` file, and it asks the reviewer to quote the rule that was broken. The same list includes any new public name, parameter or option that the pull request (PR) description does not list. It also includes a behavior change that still applies when the PR's feature is switched off. These are reported in addition to functional bugs.